Two panels on an observability engineer's Claude Code dashboard changed after a late-October upgrade. One chart of safety events went flat, and a bar labeled `custom` in the tool-server breakdown split into several named bars. He suspects a broken collector.

Both effects trace to Claude Code 2.1.312 (October 27, 2026) and its OpenTelemetry output, the telemetry his dashboard reads. That release stopped sending the `claude_code.safety_event` event, so a panel or alert built on it receives nothing from updated installs. It also changed `mcp_server.name` to report a server's real name instead of `custom`. The naming change covers a specific group: remote MCP servers with a fixed URL that are declared by plugins from the official Anthropic marketplace. He retires the safety event panel and rewrites queries that matched `custom` for those servers to use their real names.